According to Marco's chart, the most widely used Claude Code add-on in his company is called "third-party," and it comes from a marketplace also called "third-party." Nobody remembers installing anything by that name.

The value is a redaction placeholder. On `claude_code.plugin_loaded`, the OpenTelemetry event logged once per enabled plugin at session start, Claude Code replaces `plugin.name` with `"third-party"` for any plugin outside the official marketplace and the built-in bundle. `marketplace.name` is redacted to the same string under the same condition. Marco's top bar therefore lumps many different plugins together.

To see the real names, he sets:

```bash
export OTEL_LOG_TOOL_DETAILS=1
```

This also affects `plugin.version`, which comes from the plugin manifest. Claude Code sends it only when two things hold: the name is not redacted, and the manifest declares a version.